At a logistics startup, Hana wants to move a Go route-planning agent to a newer Opus model. She also keeps a hand-written log of when tools join or leave the agent's toolset, and it keeps drifting from reality. Her `go.mod` pins anthropic-sdk-go at 1.58.0.

Version 1.61.0 of the Anthropic Go SDK, released on 2026-07-24, is the release to reach. It added the `claude-opus-5` model, the identifier for Claude Opus 5. It also added tool addition and removal blocks, together with `tool_change` events, which bring tool changes into the SDK's own types.

Hana should raise her pin to 1.61.0 or later, use `claude-opus-5` as the model name, and handle `tool_change` events in place of her manual log.